**A sentence completed across two Claude API requests**

"Causing the rest of the flock" were the last words of a truncated story, and "to disperse in a whirlwind of vibrant colors" were the first words of the next response, which then carried the story to its end. The two pieces joined without a seam. The second piece came from `message2.content[0].text` in the Python SDK, where `message2` was the reply to a request ending with the partial text as an assistant message. A Claude Cookbook notebook published May 8, 2024 shows this result. The technique, assistant prefill, is accepted only on legacy Claude Haiku 4.5 and rejected with a 400 by current models.